The briefings that Andre, a mid-market rep, gets before calls read like history lessons. They tell him what happened, yet he still freezes when the buyer pushes back on timing and hangs up without a next step. Two phrases in a Claude Cowork call prep prompt fix this. Asking for "the two or three asks I should make on this call" turns the sheet from a recap into a plan, so he walks in knowing what he needs to land before the call ends. Asking for "the likely objections with our response" pairs each expected pushback with the line he will use, drawn from what has already worked on the call transcripts. Andre adds both phrases to his prompt, next to the sources he names.